To track authorship, the developer of a genealogy research tool makes everyone append a "last edited by" line to each family-tree note. The lines are often skipped, and when a birth year changes nobody can say where the edit came from. The notes are memories in a Claude Managed Agents memory store, which is in public beta under the `agent-memory-2026-07-22` header.

The platform records the author already. Each memory version, the immutable snapshot produced by a mutation, has a `created_by` field. It holds an actor object whose `type` is one of `session_actor`, `api_actor` or `user_actor`. Reading it in Python replaces the hand-written signature lines:

```python
for v in client.beta.memory_stores.memory_versions.list(store.id, memory_id=mem.id):
    print(v.id, v.operation, v.created_by.type)
```

The list is newest first, so the top line describes the latest change.